**Scaling agentic engineering: the case of Delivery Hero**

Agentic engineering is software development in which AI agents carry out coding tasks that engineers describe in natural language. At Delivery Hero its biggest product was Herogen, an autonomous software delivery agent that writes code, iterates on tests and submits pull requests for review. The company's Claude customer story ends with the plans of Rodrigue Schäfer, Vice President of Platform, which covered both growth and its consequences.

On the growth side, Schäfer intended to enlarge the team behind Herogen and to lift its year-end ambitions significantly. He was also assembling a dedicated team with a different job: supplying a Claude-based tool stack fitted to Delivery Hero's internal infrastructure. That stack was to come with built-in context for connecting to the company's payment APIs, its order APIs and its proprietary infrastructure definitions.

Schäfer was candid that faster development moves the bottleneck instead of removing it. Once agents accelerate the development phase, in his view, the constraint sits downstream, where changes reach production. "If you churn out five times more changes to your production environment, you will have five times more incidents if the change failure rate remains at the same level," he noted. The change failure rate here is the proportion of changes that fail, and his warning applies when that proportion does not move.

Delivery Hero's team was therefore working on both ends at once. It continued to expand what Herogen can build while investing in agent-driven operations and in safer rollouts.